A library-cataloging vendor is turning its zero data retention (ZDR) rollout into tickets and needs to know which ones to clone per customer. Anthropic has said the vendor's end customers apply to it directly.

Claude Platform's path has six steps. Two happen once: step 1 separates traffic into a ZDR workspace and a 30-day-retention workspace, and step 2 accepts the Platform Zero Data Retention terms. Steps 3–6 repeat for each end customer: create the user profile, send the enrollment link, check for approval, and move the traffic.

The step 2 ticket ends with checking that access is on, and it moves nobody. An end customer's traffic stays in the 30-day-retention workspace until step 6, when the data retention exemption status on its user profile is `active`.